The Qt5 dependencies guide in the partner-built Zoom plugin, part of Anthropic's knowledge-work-plugins repository, lays out Qt5 setup for the Zoom Video SDK on Linux as four numbered steps. First, the SDK archive is extracted. Second, the Qt5 libraries bundled with the SDK are copied into the SDK library directory, `lib/zoom_video_sdk`. Third, unversioned symlinks are created for those libraries. Fourth, the library path is set so that it includes that directory.